While a slow custom tool runs for minutes, Claude needs a way to signal that it has nothing left to do until the result comes in. On the Messages API, the application provides that by adding one more entry to the `tools` array, next to its own tools. No description or input schema is written for this entry. The complete declaration is `{ "type": "wait_20261101", "name": "wait" }`, and it is called the wait tool. Async tools require it, need no beta header of their own, and work on Claude Opus 4.8 and newer models.